The slide deck for an outdoor retailer's camping-gear recommender is nearly done. Its developer copied the winning response times straight from the rounds in which the winners were picked, and added a line announcing which Claude API setup will ship.

Both steps depart from the measured latency search, the Claude API method for weighing many speed changes on an eval. The search ends with two chosen results, the best at no more than today's cost and the best within the cost limit per task. Its last stage re-runs both in a fresh pass, meaning they run interleaved over the same tasks with the current setup included as the baseline. The numbers from that pass are the ones reported. The choice then belongs to the user, here the retailer's product lead, who decides from those figures. The developer runs the fresh pass, swaps in its numbers, and leaves the shipping decision open.